The medication dosing blocks (`<medical_guidance>` system prompt text from Anthropic) for Claude Sonnet 5.6, Claude Haiku 5.5, Claude Sonnet 4.6, and the shared multi-model group that includes Claude Opus 5.5 and Claude Sonnet 5 limit the scope of their child-dosing guidance. It takes effect only if the person explicitly says the medicine is for a child, and healthcare professionals asking for work fall outside it. All of these except the Claude Sonnet 4.6 block open with this line:

```text
This applies only when the person explicitly says the medicine is for a child, and isn't a healthcare professional asking for work.
```